**Worked example: a teacher's log for a review guide**

This example follows a science teacher through Part II of the end-to-end 4D workflow exercise in AI Fluency for K-12 Educators, a Claude Academy course. The 4D workflow applies Delegation, Description, Discernment, and Diligence to one real task, and Part II asks the educator to work with AI while taking notes. Her task is a unit review guide.

*Request and framing.* She asks an AI tool for review questions on the unit's topics. After reading the first draft, she revises the prompt to name the grade level, and she records both versions.

*Right, wrong, thin, missing.* The vocabulary questions are accurate. The questions on lab skills are thin, and one topic is missing.

*Kept, changed, thrown out.* She keeps the vocabulary set, rewrites the lab questions, and discards two items on material that she never taught. Each entry in the log includes her reason.

*What only she could add.* She writes a question about an experiment that her class ran.

Most of this log was written after the AI had delivered its draft. The course holds that the work isn't "done" when the AI finishes and that the educator belongs in the loop. Her notes show the driver's-seat role that the course describes: she chose what AI touched, shaped its responses, evaluated what it returned, and took full ownership of the guide.

After completing her own debrief, she brings the log to a colleague. They talk through how each of them worked, since the course intends that conversation for sharing processes and not for comparing outputs.